**The Zoom API request inside `createMeetingCommand`**

`createMeetingCommand`, the meeting creation example in the partner-built Zoom plugin (anthropics/knowledge-work-plugins), sends `POST https://api.zoom.us/v2/users/{hostUserId}/meetings` with a bearer token obtained from the token broker. Its input type comments `hostUserId` as an "explicit user for S2S" (server-to-server). The JSON body has four fields.

```ts
const token = await deps.tokenBroker.getToken();
const res = await fetch(
  `https://api.zoom.us/v2/users/${encodeURIComponent(input.hostUserId)}/meetings`,
  {
    method: 'POST',
    headers: {
      Authorization: `Bearer ${token}`,
      'Content-Type': 'application/json',
    },
    body: JSON.stringify({
      topic: input.topic,
      type: 2,
      start_time: input.startTime,
      duration: input.duration,
    }),
  },
);
```